# Worked example: Code in Claude Desktop for one team, web search for everyone

An owner of Operations Bureau, an organization in Claude for Government, wants only the engineers to have Code in Claude Desktop and wants all members to have web search.

**The engineers' group.** The engineers belong to a group in the agency's identity provider. Earlier, a tenant administrator set up directory sync (SCIM provisioning) by pasting the SCIM base URL and token into the provider's provisioning settings, selecting the users and groups to sync, and switching provisioning on. The first sync placed the group under **Directory groups**, on the page that also lists synced people still waiting to be linked to an account.

**Turning Code off, then on.** In the admin view, the owner opens **Config** under **Settings**, the page that sets product behavior. The tenant has the same page and the organization starts from the tenant's values, so the owner reads the scope bar at the top to confirm that the organization is the level being edited. Under **Product availability**, which governs the products and features members receive, the owner turns Code in Claude Desktop off and saves. Next the owner selects the engineers' group in the scope bar, turns Code in Claude Desktop back on, and saves again.

**Web search.** The owner sets the scope bar back to the organization. **Web search** sits under **Integrations** and starts out off. The owner turns it on, saves, and acknowledges how search works. **Require approval for each search** stays on, so members approve every search.

**Rollout.** No push follows. Claude Desktop checks for changes at launch and during use, and prompts for a restart where one is needed.